A script that needs to look up an organization's Claude API limits, or to set the limits of a workspace, can do so in code instead of relying on a person opening the Claude Console. An automated setup step that assigns limits to a team's workspace is one example. Both tasks, reading limits and setting workspace limits, are handled by the Rate Limits API.